**Since every agent in a Managed Agents session shares one filesystem, I'm nervous about my research helper touching the lead's files. Which tools should it get so it's read-only but still useful?**

Enable five tools from `agent_toolset_20260401`: `read`, `glob` and `grep` for files, plus `web_fetch` and `web_search` for the web. Disable the rest through `default_config`. You're right that agents in a Claude Managed Agents multiagent session (beta) share the container and filesystem, but each agent's tools come from its own config, so the researcher can be restricted while the lead is not. In Python:

```python
worker = client.beta.agents.create(
    name="Web researcher",
    model="claude-haiku-5-5",
    tools=[{
        "type": "agent_toolset_20260401",
        "default_config": {"enabled": False, "permission_policy": {"type": "auto"}},
        "configs": [{"name": n, "enabled": True}
                    for n in ("read", "glob", "grep", "web_fetch", "web_search")],
    }],
)
```